A developer who needs to read the real HTTP traffic behind a Claude API command can have the `ant` command-line tool print it. The printout covers the outgoing request and the incoming response for the command being run, and it includes the headers and the body of each. The flag that turns this on is `--debug`. Listing models with the traffic visible looks like this:

```bash
ant --debug models list
```